The Speko plugin for Claude places phone calls from a plain-language request. Its Claude marketplace listing gives the example "Call this number and ask if they are open on Sunday": with Speko connected, Claude makes the call from a number on the user's Speko account, and afterwards it brings back both the transcript and the recording of that call.